One question in a 100-question evaluation produced an error, and the evaluation kept going. This happened in the recorded end-to-end run of Anthropic's Claude Cookbook guide on retrieval augmented generation (July 2, 2024), which used Claude 3 Haiku for generation and Claude 3.5 Sonnet as the judge. After the error, the log reported 70 of 100 questions processed with a current accuracy of 0.8000 and moved on to question 71. The message it had logged was `XML parsing error: mismatched tag`.